**503 while deleting a `draining` bucket's record**

A 503 error has a simple meaning when it comes from a Claude Admin API delete of an External Storage, Anthropic's record of a customer-owned Amazon S3 bucket, while that bucket's status is `draining`. Nothing changed. This applies to buckets used with Enterprise Frontier Safeguards (EFS, beta), and the response to it is to send the same delete again later.